A dog-grooming salon's appointment app is getting a feature that writes friendly reminder texts with Claude. Its developer is filling in the project's setup script and needs the one line that pulls in the library, so that a fresh checkout works for the next person.

For PHP, Anthropic ships an official SDK that installs through Composer. The install command lists two packages, the SDK and Guzzle:

```bash
composer require "anthropic-ai/sdk" "guzzlehttp/guzzle"
```

With both in place, the app can create the main client for the Claude API:

```php
use Anthropic\Client;

$client = new Client();
```

Two cloud clients need one more package each. Reading AWS credentials from the environment for Amazon Bedrock requires `aws/aws-sdk-php`, and the Google Vertex AI client requires `google/auth`. The salon calls the Claude API directly, so the two-package line is its whole installation.